Owen has read a colleague's pull request and is happy with it. The approval check is waiting on one more person, and he wants to give his sign-off in a comment.

Claude Approvals supports this. Its **Claude Approvals** check reports who still has to approve a GitHub pull request, and this command can count as Owen's approval of the latest commit for that check:

```
@claude approve
```

He needs write access, posts it as a new comment, and makes it the comment's only text, so a "nice work" note goes in a separate comment.

To name a specific commit, he adds its full SHA. On a pull request from a fork, the SHA is required:

```
@claude approve 3f9a1c07b2e84d65a0c1f7e92b4d8a6c5e0f1b23
```